Code Review is the Claude Ship agent that finds problems in GitHub pull requests. It reads a change alongside the code around it and looks for issues such as logic errors, security vulnerabilities, and broken edge cases. Findings appear as inline comments on the affected lines, ranked by severity. Code Review is generally available as part of Claude Ship on Team and Enterprise plans. Because Claude Ship uses AI, it may miss some issues.